The `crm-autopilot` skill in Anthropic's small-business plugin tells Claude not to change a HubSpot deal's `dealstage` (its pipeline stage) on the strength of email wording such as "we're moving forward." Customers also use that phrase about moving forward with an evaluation or a procurement step. Owners have context the skill lacks, and auto-advancing a stage is destructive to the pipeline. Claude is to flag the evidence, state the current stage, and hold the write until the owner gives an explicit go-ahead.